**`/hooks` and `--debug-file`: verifying a Claude Code hook**

`/hooks` lets you confirm that a hook is set up in Claude Code; for a hook that rewrites Bash test commands before they run, check that it appears under PreToolUse. `--debug-file` offers a second check. Start Claude Code this way and ask Claude to run `npm test`:

```bash
claude --debug-file ./claude-debug.txt
```

When the hook rewrites the command, that log file contains a `modified tool input keys` line listing `command` and the other Bash input fields.